**Onboarding note: three modules for new engineers**

*Context.* Our team calls Claude through Google Cloud's Vertex AI. For new engineers we have selected three modules from the Claude Academy course "Claude on Google Cloud", each tied to a kind of work they will review or write.

*Prompt writing.* Assign "Prompt engineering techniques". After an introductory "Prompt engineering" lesson, it offers "Being clear and direct", "Being specific", "Structure with XML tags" and "Providing examples". The closing "Quiz on prompt engineering techniques" is the third of the course's nine quizzes and is listed at 5 minutes. The lesson that follows it, "Introducing tool use", already belongs to the next module, so engineers can stop there.

*Capabilities.* Assign "Features of Claude" so that engineers meet extended thinking, image support and citations before proposing a design. The module's second half is devoted to prompt caching. Anyone who plans to use caching should take "Rules of prompt caching" as well as the introductory lesson and "Prompt caching in action".

*Architecture.* Assign "Agents and workflows" for design discussions. Its workflow lessons are "Parallelization workflows", "Chaining workflows" and "Routing workflows". The agent material follows in "Agents and tools" and "Environment inspection". The final lesson, "Workflows vs agents", sets the two approaches side by side.

*Order.* Follow the course sequence: prompt engineering is the third topic module, Features of Claude the sixth, and Agents and workflows the eighth and last.